**Q: When my MCP tool fails partway through its work, I've been returning a JSON-RPC error. That's the standard way to report failure, isn't it?**

For failures that originate in the tool, it is the wrong channel. Model Context Protocol (MCP) version 2026-07-28 says such errors SHOULD be reported inside the `CallToolResult`, the normal result of `tools/call`, with `isError` set to true, and not as a protocol-level error response. Otherwise the LLM would be unable to see that an error occurred and self-correct.

```json
{
  "resultType": "complete",
  "content": [
    {
      "type": "text",
      "text": "Invalid departure date: must be in the future. Current date is 08/08/2025."
    }
  ],
  "isError": true
}
```

MCP error responses are still the right choice for errors in finding the tool, for a server that doesn't support tool calls, and for other exceptional conditions.